`option.WithMiddleware(betafallback.BetaRefusalFallbackMiddleware(...))` registers client-side refusal fallbacks in the Claude Go SDK, letting a fallback model serve a request refused by Claude Fable 5.2. Its position matters when a `bedrock.With...` or `vertex.With...` option is present: it has to be passed to `anthropic.NewClient` ahead of that option. Listed afterward, or attached to a single call, it silently does nothing.

```go
client := anthropic.NewClient(
    option.WithMiddleware(betafallback.BetaRefusalFallbackMiddleware(...)), // first; arguments elided
    // the bedrock.With... or vertex.With... option goes here, after it
)
```